**Q: What does Claude need out of QuickBooks when it helps close a month with Anthropic's small-business plugin?**

Two reports, both covering the target month. The QuickBooks reconciliation reference of the month-end-prep skill, part of Anthropic's small-business plugin in the anthropics/knowledge-work-plugins repository, tells Claude to pull the **Profit and Loss** report and the **Transaction List by Date** report. An equivalent transaction register can stand in for the second one.

The two serve different jobs. The Profit and Loss report (P&L) supplies summary figures such as revenue, gross profit and net income. The transaction register supplies the individual line items, which the skill uses to flag uncategorized transactions and to detect duplicates.